`team_chat:read:retention:admin` and `team_chat:update:retention:admin` are the granular OAuth scopes for getting and updating the retention policy of a Zoom Team Chat channel at the account level. Two neighbouring endpoints are also admin-only: `team_chat:read:list_channel_activity_logs:admin` covers listing channel activity logs, and `team_chat:read:list_channels:admin` covers listing the account's public channels. No plain variants are shown for these four endpoints in `granular-scopes.md`, part of the Zoom plugin in Anthropic's `knowledge-work-plugins` repository.